A project coordinator spends most afternoons on calls and then forgets who agreed to do what. She wants software that captures the conversation, and she would like to pick from products that use Claude.

Anthropic's "Powered by Claude" directory, a curated list of businesses that use Claude, has two entries that fit. Highlight AI is described as a context-aware desktop assistant that automatically detects meetings and tasks, transcribes calls, and helps with writing and research. It is listed under Communications and under Data and analytics. Otter.ai, listed under Communications, provides AI-powered transcription and meeting notes: it converts speech to text automatically and generates summaries of meetings and conversations.

Both entries cover transcription. Highlight AI's listing also names task detection and writing help, while Otter.ai's names summaries, so she can choose by whichever she needs more.